**Incident write-up: the server that would not come back up**

*System:* self-hosted Claude Managed Agents, sending model calls through a model gateway (the service in front of the model).

*Impact.* For one afternoon no turn completed in any session. Later the server failed to start for a short period.

*Timeline*

1. Agents failed on every turn, including one-line prompts. The on-call engineer began where this symptom calls for: the gateway's address and its credential. Both were correct.
2. The gateway's log showed it refusing streamed calls. With streaming on, that refusal breaks each turn whatever the reply length. The gateway's owners said they could not make it accept streaming, so the team chose to turn streaming off.
3. Before touching the provider or the `streaming` setting, the engineer raised the read timeouts on the gateway and on its proxies to 20 minutes, the default value of `limits.model_call_timeout`.
4. The server was using a provider other than `gateway`, so it had to move to `gateway` before streaming could be disabled. The engineer made the switch, and the server refused to start.
5. The cause was `inference.model_fallback`, still in the configuration. The `gateway` provider doesn't accept that setting. After it was deleted, the server started.
6. The engineer set `inference.gateway.streaming` to `false`, the last step of the procedure, and applied the change. Turns completed again.

*Corrections to the runbook*

- Remove every setting that `gateway` doesn't accept first, and switch providers second.
- Read the gateway's log early. If it shows the gateway refusing part of the request, bring the gateway in line with the model gateway requirements.